Crawl, Walk and Run are the three general maturity stages in Anthropic's article "The path to an AI-native SDLC." At Crawl, people prompt. At Walk, people approve. At Run, people set limits and/or policies. After identifying the stage of the software development lifecycle (SDLC) with the longest wait, a team uses this scale to determine its current maturity stage and its desired end state.